Choosing a cheaper model in the current Claude lineup does not shrink the context window or the output limit, which stay at 1M tokens and 128K tokens. What changes is the base rate per million tokens. It halves from $8 input and $40 output on Claude Fable 5.2 to $4 and $20 on Claude Opus 5.6, then halves again to $2 and $10 on Claude Sonnet 5.6. The lowest entry, starting from $0.10 and $0.50, is Claude Haiku 5.5.